Starting Remote Control and running `claude ultrareview` are two separate Claude Code actions that can fail on the same condition: the workspace isn't trusted. Someone who has only met this failure with Remote Control may therefore see it again with Ultrareview. For either action, the text that Claude Code prints is `Error: Workspace not trusted`.